**Q: Is inference geo something I can choose per session in Claude Managed Agents, or only on the agent?**

You can choose it per session. Create the session with the `agent_with_overrides` form, which replaces parts of the agent's configuration for that session only, and put `inference_geo` inside the override's `model` object. In Python:

```python
session = client.beta.sessions.create(
    agent={
        "type": "agent_with_overrides",
        "id": agent.id,
        "model": {"id": "claude-opus-5-6", "inference_geo": chosen_geo},
    },
    environment_id=environment_id,
)
```

The value is applied to the session, and it is validated against the workspace's `allowed_inference_geos` at the moment the session is created, so `chosen_geo` must be one that the workspace allows. Because this object replaces the agent's `model` object in full, the agent's `effort` isn't carried over. Add `effort` to the object if you want a level other than the model's default.